Claude Tag, the product that lets a team ask Claude for work from a channel thread, makes its bug fixes on its own copy of the code. It opens the resulting pull request under its own GitHub account. Because of that, the branch protection and review rules that the team has set apply to Claude's pull request. Whether the change merges is a decision for an engineer.